**Step 1c of the tres-report-create skill**

Step 1c is a mandatory check in `tres-report-create`, the report-generation skill of the TRES Finance plugin for Claude Code. It confirms that a report row really exists, and it runs right after every export trigger, before the user hears that anything succeeded. The skill explains why: a trigger is only a side effect of a GraphQL query. When the request is slightly malformed, through inline literals in place of variables, a renamed variable like `$ef`, or a missing required param, the TRES BFF answers `200` with `errors: null` and silently creates no report.